A quality engineer can't find a completed 8D report during setup and suggests that Claude simply use a standard layout from general practice. The `onboarding` skill of the Claude for Manufacturing plugin rules that out: Claude is to derive each template's structure from one real example and never from a generic version. The reason given is that a customer-required 8D has a contractual shape, and a plausible-looking substitute is worse than an admitted gap.

She doesn't have to produce the file right away. Templates are collected whenever the user has them to hand and can be deferred freely, and Claude is told to say so honestly without implying urgency. A plant that hasn't yet run a trade study, for instance, has no reason to produce a trade study memo template on day one.